# Forum reply: "My hotel concierge bot on the Claude API needs to change behavior mid-stay"

You wrote that one guest's conversation lasts several days and that you rewrite the system prompt and the tools array when the guest checks in. Prompt caching works by reusing a prompt prefix, and those rewrites change it. Claude Platform has a feature for each kind of change you described.

**Lasting instructions.** When the guest checks in and Claude should start using the room number, add a mid-conversation system message. It is a system instruction inserted partway through the conversation, and it changes neither the top-level system prompt nor the cached prefix before it.

**One-off notes.** "The pool is closed this afternoon" only matters for the next reply. A turn-scoped system message is a mid-conversation system message that applies until the next user message. After that it remains in the history, where it renders nothing and costs no input tokens.

**Tools.** Your room-service tool should appear at check-in and disappear at checkout. Mid-conversation tool changes offer or withdraw tools with no edit to the tools array, which keeps the cached prefix valid.

**Harder questions.** Effort controls how many tokens Claude spends on a response, a trade between thoroughness and token efficiency. If a guest moves from small talk to planning a three-day itinerary, per-message effort changes the level for later turns through a per-message `output_config`, and the prompt cache is kept.

For the caching itself, automatic caching suits a conversation that keeps growing. One top-level `cache_control` field places the cache breakpoint on the last cacheable block and moves it forward as turns accumulate. If misses continue after these changes, cache diagnostics compares a request with your previous one and reports where the prompt prefix changed.